`str_replace_based_edit_tool`, Claude's text editor tool for viewing and modifying files, works in the same Messages API request as other Claude tools. Two checks go with such a combination. First, the tool version, for example `text_editor_20250728`, must be matched with the model being used. Second, the additional token usage has to be accounted for across all tools in the request, not for the editor alone.